The Claude API is callable from code inside a Claude Managed Agents (beta) sandbox that uses `limited` networking, provided the environment's `allowed_hosts` list lets the sandbox reach `api.anthropic.com`. Reaching the host does not guarantee success. The API rejects some of these calls, and two things determine which: what the call does, and which organization owns the key it uses. Before December 14, 2026, the API rejects fewer of them. Separately, the agent should not be given a Claude API key or access token in any environment, even in a vault.